**Q: I've got my training conversations in one big JSON array. Can I hand that straight to Amazon Bedrock to finetune Claude?**

Not in that form. The August 2024 Claude Cookbook tutorial on finetuning Claude 3 Haiku says a dataset for Amazon Bedrock finetuning has to be a JSONL file. JSONL means that every line of the file holds its own JSON object, so you need to split your array into one object per line.

Each object follows this structure, spread over several lines here for readability, with `...` standing for further turns:

```
{
  "system": "<optional_system_message>",
  "messages": [
    {"role": "user", "content": "user message"},
    {"role": "assistant", "content": "assistant response"},
    ...
  ]
}
```

The conversation goes in `messages` as `role` and `content` pairs, and a system message, if you want one, goes in `system`.